Spend limits and rate limits are both enforced by the Claude API, and they share two purposes: preventing misuse and managing capacity. The spend limit sets the maximum monthly cost of an organization's API usage. The rate limits set the maximum requests and tokens per minute. An organization is subject to both, since each usage tier includes the two kinds of limit together.